A research agent compiling supplier comparisons for a furniture retailer hits a failed lookup and signs off with "I'll retry that and finish the table." The developer has been scanning final messages for "I'll" and resubmitting those jobs.

Claude Fable 5.1 can be asked to run that inspection itself. Anthropic's autonomy block, a system prompt addition against early stopping, contains an end-of-turn self-check:

```text
Before ending your turn, check your last paragraph. If it is a plan, an analysis, a question, a list of next steps, or a promise about work you have not done ('I'll…', 'let me know when…'), do that work now with tool calls. That includes retrying after errors and gathering missing information yourself. Do not stop because the context or session is long. End your turn only when the task is complete or you are blocked on input only the user can provide.
```

The paragraph directs Claude Fable 5.1 to retry the lookup with a tool call. It allows two exits, completion or a need for the user's input, and session length is neither.